**`/workspace` and the always-on Linux worker**

`/workspace` is the working directory to give an `ant` worker on Linux, since Anthropic's cloud sandboxes keep skills and repositories at that path. For a Claude Managed Agents self-hosted environment (beta) on the Claude API, export the environment key and ID, create the directory and start polling:

```bash
export ANTHROPIC_ENVIRONMENT_KEY="sk-ant-oat01-..."
export ANTHROPIC_ENVIRONMENT_ID="env_..."
sudo mkdir -p /workspace && sudo chown "$USER" /workspace
ant beta:worker poll --workdir /workspace
```

Polling continues until you stop the worker. Leaving off `--workdir` makes it work in the current directory.